Imagine a click that spawns a tab and then fails. With the browser use tool on the Claude API (`browser_toolset_20260801`), your application answers with error text and `is_error: true`, and such a result has no room for tab state because `browser_state` blocks are never attached to errors. The new tab becomes visible once a later call succeeds: the next successful result lists it among all open tabs in `tabs`. It gets no `tab_opened` state change.